**Q: I keep writing Mermaid diagrams in chats with Claude and then pasting them somewhere else to see whether they render. Is there a plugin that shows them directly?**

Mermaid Chart, a plugin listed in the Claude marketplace, is aimed at that job. According to its listing, it does three things with Mermaid diagrams. It validates the Mermaid syntax, it renders the diagram as high-quality SVG, and it displays the result instantly in an interactive UI. Inside that interface, the listing says, users can preview a diagram, zoom, and iterate in real time. That description is the listing's own claim about the plugin. The marketplace page for Mermaid Chart carries an "Add to Claude" link.